**Briefing: the MSApps Agents MD Optimizer plugin**

MSApps Agents MD Optimizer is a plugin listed in the Claude marketplace. It works on agent-instruction files, meaning files such as CLAUDE.md and AGENTS.md that hold written instructions for an AI agent. Its marketplace listing describes two jobs. The first is to audit an instruction file that has become bloated and rewrite it lean. The second is to author a new file from scratch, following what the listing calls the 200-line "recipe book" principle.

**What comes with it.** The plugin includes one component, a skill named `agents-md-optimizer`. The skill's description gives its scope as CLAUDE.md, AGENTS.md, and "their local/user-level variants," so it reaches beyond those two main files. The same skill handles both jobs: auditing and rewriting an existing file, and writing a fresh one.

**What it looks for.** An anti-pattern is a common habit that works against its own purpose. According to the listing, the plugin detects anti-patterns in agent-instruction files, and it names four examples:

- embedded API docs
- negative rules
- tutorials
- preemptive file preloads

These four are introduced with the word "like," so they illustrate the kind of content the plugin detects and are not presented as a complete list.

**Where it is listed.** The plugin's page is at claude.com/marketplace/plugins/msapps-agents-md-optimizer, and it carries an "Add to Claude" link.